**A key with an unfamiliar label**

Omar's key inventory lists an entry called "billing-export", but no key with that label exists any more. He can't tell if a colleague relabelled it or switched it off.

The Compliance API activity `scoped_api_key_updated` covers both possibilities: it records that a scoped API key was renamed or that its activation state changed. It comes from `GET /v1/compliance/activities` and includes `api_key_id`, the tagged ID of the updated key. An optional `updates` array describes the changes. Every entry has a `type` of `"activation_state"`, `"name"` or `"unspecified"`, along with `previous_value` and `current_value` strings.

A rename entry in `updates` would look like this:

```json
{
  "type": "name",
  "previous_value": "billing-export",
  "current_value": "finance-export"
}
```

Omar searches the `"name"` entries for his old label in `previous_value`, then stores `api_key_id` in the inventory.